`worker.HandleItem` in the Go SDK services one claimed work item for a Claude Managed Agents self-hosted sandbox. A webhook-driven drain calls it once for each item that `poller.Next()` advances to on a work poller. Its `environments.HandleItemOptions` take the work ID, environment ID, session ID and secret from the item, plus the environment key from your own variable.

```go
worker.HandleItem(ctx, environments.HandleItemOptions{
    WorkID:         item.ID,
    EnvironmentID:  item.EnvironmentID,
    SessionID:      item.Data.ID,
    EnvironmentKey: environmentKey,
    WorkSecret:     item.Secret,
})
```